**Every API I've used bumps the modified timestamp when something changes. Can `UpdatedAt` in C# drive my Enterprise Frontier Safeguards rechecks?**

Not reliably. A change in a customer's Enterprise Frontier Safeguards (EFS) status doesn't always update the user profile's `updated_at` field, which is `UpdatedAt` in C# and Go and `updatedAt` in Java and PHP. An old timestamp therefore doesn't prove that the status is the same, and filtering on it can skip customers whose status moved.

Read the status directly by retrieving the profile with `GET /v1/user_profiles/{id}` and checking `programs.efs` (`Programs.Efs` in C#). The `user_profile.program_status_updated` webhook event points to customers worth rechecking, and a scheduled check covers changes that send no event.